"Can we make it snappier?" asks the owner of an online sneaker store after trying the sizing and returns chat. The agent runs on Claude Opus 5.6 through the Claude API and its answers are good. The developer assumes that more speed means replacing the model and starts planning the swap.

A smaller change comes first. For faster replies from a Claude customer support agent, lower the effort level and keep the current model. Claude Opus 5.6 is the suggested starting model because it balances cost, accuracy and response time, and reducing effort is the first lever for the last of those.

A model change is the second step. If retrieval-augmented generation (RAG), tool use or long prompts still make replies too slow at lower effort, try Claude Haiku 5.5. That model is fastest at `low` effort, which suits chat and short tool tasks.